**Finding assets and linking them together**

For finding media assets from Claude, one marketplace listing names both a search tool, `search-assets`, and a visual search tool, `visual-search-assets`. For relations between assets, it names one tool to create them, `create-asset-relations`, and another to delete them, `delete-asset-relations`. These four tools belong to the Cloudinary connector in the Claude marketplace, which lists 22 tools in total.